An agent attempt can have nearly all of its turns fit comfortably and still be lost when one turn runs over the output limit. On Anthropic's internal repository tasks, Claude Fable 5.2 exceeded 16,384 tokens in 1.7% of turns when allowed more room, yet limiting responses to 16,384 tokens cut short 85% of its attempts. Room for that occasional long turn is what a higher `max_tokens` value on the Claude API buys.